An IT administrator at a training company manages his team's library in Padlet. He has thirty new hires to invite, a company email domain to approve, and sign-in settings to check, and he wants to know which named actions exist for that work in Claude.

The Padlet connector for Claude has library-administration tools, meant for school and team library admins. For bringing people in, there are `bulk_invite_library_members`, `get_library_invite_links`, and `add_library_approved_domain`. Single sign-on configuration covers SAML and OAuth providers, and the related tools include `create_library_saml_connection` and `get_library_oauth_settings`. For content safety and allowed attachment types, the list has `get_library_content_safety` and `get_library_attachment_type_settings`.

These tools run against his own Padlet account, so they can see and change only what he could see and change in Padlet itself.